The aia-generation skill, which runs AI impact assessments in the ai-governance-legal plugin of Anthropic's claude-for-legal repository, passes regulatory follow-up to another skill. If the assessment reveals new regulatory obligations, it hands off to reg-gap-analysis, and that skill tracks the gap. The examples given for such obligations are high-risk status under the EU AI Act and a new sector rule.